**Why did the lead call `wait_for_message` three times? I expected one call to return all the reports.**

The call wakes when new messages arrive, and the reports arrived separately. In the sample run of the async subagents pattern in the Claude Cookbook recipe "Async multi-agent orchestration" (June 2026, Python SDK, `claude-opus-4-8`), the three helpers slept 1, 2 and 3 seconds, so they finished at different times. Each wait by the lead agent returned `woke: new messages` and brought in a single report:

```
[lead] wait_for_message({}) → woke: new messages
[lead] ← received from helper1: done, slept 1s
```

The second call delivered helper2's "done, slept 2s", and the third delivered helper3's "done, slept 3s".